**The effort habit in Claude Code: default first, one level at a time**

The recommended habit for managing effort in Claude Code is a short loop: begin at the default level, watch what comes back, and move one level at a time. Effort is the setting for how hard the model works. Unfinished work suggests a step up, while overthinking or tasks you never assigned suggests a step down. Running the loop repeatedly teaches you which level a task needs and gives you reasons you can explain to a coworker or an admin.